**I'm new to deploying Claude Desktop on 3P. One of our local MCP servers is slow to launch. How long does the app give it, and can I allow more time?**

The default wait is 120 seconds. The setting that controls it is `startupTimeoutSec`, an integer on the server's `stdio` (local command) entry in the `managedMcpServers` configuration key. It is the longest Claude Desktop on 3P waits for the server both to start and to list its tools, so a slower server needs a larger number:

```json
{
  "name": "search-index",
  "transport": "stdio",
  "command": "/opt/acme/search-mcp",
  "startupTimeoutSec": 240
}
```